Choosing a model came last for a construction firm whose agent tracks permit status on city websites. The firm runs on Amazon Bedrock, and a developer penciled in Claude Opus 5.6 after seeing it supported on the Claude API.

That model is missing from the Amazon Bedrock list for the browser use tool (`browser_toolset_20260801`), which lets Claude operate a browser that the application runs. On Amazon Bedrock the tool is available through the Messages API with Claude Fable 5.1, Mythos 5.1, Fable 5, Mythos 5, Opus 5.5, Opus 5, Opus 4.8, Sonnet 5.5, Sonnet 5 and Haiku 5.5. Four models from the Claude API list are absent: Claude Fable 5.2, Mythos 5.2, Opus 5.6 and Sonnet 5.6. The developer can pick Claude Opus 5.5 instead. Amazon Bedrock (bedrock-runtime) is a separate entry with a different list, which does include Claude Opus 5.6.